**Using a connector other than the pre-configured one**

A user of Anthropic's productivity plugin whose tool is not among the ready-made connections is not shut out: according to the plugin's CONNECTORS.md, any MCP server (a connector to a tool) works as long as it belongs to the relevant category, for example knowledge base or chat. The plugin, which lives in the anthropics/knowledge-work-plugins repository, does ship with particular servers already set up, and those defaults are defined in its `.mcp.json` file.